All git worktrees of a repository share a single location for a local Claude Code plugin marketplace that is declared by relative path. A session started inside a worktree reads the marketplace from the main checkout and not from the worktree's own folder, because the main checkout is the base for resolving the path. This rule covers relative paths in the two local marketplace source types, `directory` and `file`.